**Letting the report and the analyzer see images from an eval run**

Two readers need access to an image from a Claude-powered app's eval transcript: the report, which displays a thumbnail, and the analyzer subagent, which proposes the next hill-climbing change and may open the actual file. A stub like `<[binary: 12kB]>` points to no file, so it is only a fallback for a payload that does not merit saving. Otherwise the payload is saved as a sidecar file, and the trace refers to it in markdown at the spot in the turn where it occurred. Non-image payloads are linked, and images are written as:

```markdown
![](<path from flow root>)
```